**Q: If I mention a design doc, the doc-coauthoring skill locks me into its whole process, doesn't it? Sometimes I just want to write loosely.**

No, the choice stays with you. Anthropic's doc-coauthoring skill, from the anthropics/skills GitHub repository, tells Claude to offer its workflow rather than impose it. Claude is to explain the three stages (Context Gathering, Refinement & Structure, and Reader Testing) and to note that the approach helps the doc work well when others read it, including when they paste it into Claude. It then asks whether you want to try the workflow or prefer to work freeform. If you decline, the skill has Claude work freeform. If you accept, it proceeds to Stage 1, Context Gathering.